Caching a large document might seem like a way to stay in a cheaper price tier, but it does not shorten the prompt as measured for pricing. A request with 96,000 tokens served as a cache hit and 8,000 other input tokens has a 104,000-token prompt, because cache reads count toward length, as do cache writes. That total is over 100,000 tokens, so the request pays the higher of two price sets. The model priced this way on the Claude API is Claude Haiku 5.5.